# Questions organization owners ask about seats in Claude for government

**What exactly is a seat?**
It is the entitlement for one person to use Claude. Every seat belongs to a seat tier, so holding a seat always means holding it on some tier.

**Someone new joined our organization and already has a seat. How did that happen?**
Routing rules on the **Identity and access** page place new people in organizations. A person who arrives in an organization through one of those rules can be given a seat automatically.

**I can see a tier, but I can't put anyone on it. Why?**
For tiers that come from a billing account's pool of seats, an organization can place people on a tier only while it holds seats on that tier. Someone who can change the account's allocations may have set the tier to 0 for your organization on the **Seats** page in the tenant admin portal, which is how a tier is limited to certain organizations.

**Shouldn't a tier disappear once our allocation is 0?**
No. Owners can still see it, shown among the tiers that the organization has no seats on.

**Does every organization depend on a share of a pool?**
Organizations that create their own seat tiers don't need a pool. Where a billing account does have a pool, it is divided among the organizations that the account funds, and owners then assign tiers to their users.